**Q: We paid a bunch of freelancers last year and I want to hand my accountant something tidy. What does the contractor paperwork from the Small Business plugin look like?**

A: Anthropic's tax-season-organizer skill produces a 1099 prep package with seven sections in this order:

1. Header
2. Summary
3. 1099-NEC candidates table
4. Missing W-9 action list
5. Near-threshold table
6. Payment processor note
7. Next steps checklist

1099-NEC and W-9 are the tax forms that the package tracks for each contractor. The header is an H2 (second-level heading) reading "1099 prep list" with the tax year. Its subline carries the prepared date, "For review by your accountant," and "Not tax advice."